**I'm reviewing a client's Claude API costs. They told me their monthly total and sent some logged `usage` records, but I have no usage or cost reports. They want dollars. How do I present savings?**

Lead with a percentage of the current bill. That is the form supported by app-side `usage` logs, and it also applies when a reported bill total is all you have. Dollars can appear, but only in a parenthetical after the percentage:

```
(~ $Y at your reported $X/mo)
```

The percentage is what you are claiming as the savings ceiling for each lever. The dollar amount is just your client's own arithmetic on the total they reported. A dollar range labeled `measured` requires the usage and cost reports.